**Q: What does the result usually look like when you count how often each prompt instruction gets acted on in Claude API transcripts?**

Expect a mixed picture. This count, called an engagement census, tallies the artifacts each instruction demands, after subtracting the prompt's own occurrences of each marker. In one measured case, a forced-reasoning ritual (an instruction demanding reasoning blocks) counted zero everywhere, while a plan-file instruction was engaged in 17 of 20 runs. One finding says little about the next instruction, so judge each separately. The ignored ritual was dead weight, nearly free while cached, whereas the plan-file rule was producing real writes in most runs. Those counts come from a single case; your own transcripts need their own census.